**Questions and answers: where a Claude Academy course teaches prompts**

*Which course is this about?*
It is "Claude with Google Cloud's Vertex AI", offered at academy.claude.com. The course runs from Accessing Claude with the API through Prompt evaluation, Prompt engineering techniques, Tool use with Claude, Retrieval Augmented Generation, Features of Claude, Model Context Protocol and Agents and workflows, and it ends with a Final assessment. Three of these sections have several lessons on prompts.

*Where does it teach writing a prompt?*
"Prompt engineering techniques" does. After an introduction, its four technique lessons are "Being clear and direct", "Being specific", "Structure with XML tags" and "Providing examples".

*Where does it teach testing a prompt?*
That is the subject of "Prompt evaluation", which is placed just before the engineering techniques. Learners see a typical eval (evaluation) workflow, then lessons on generating test datasets and on running the eval.

*Which grading methods have lessons?*
Two do: model based grading and code based grading. Both are in "Prompt evaluation".

*Why do prompts appear again under Model Context Protocol?*
The Model Context Protocol (MCP) section treats prompts as one of its own topics, in the lessons "Defining prompts" and "Prompts in the client". They come near its end, after lessons on MCP clients, defining tools with MCP, the server inspector, implementing a client, and defining and accessing resources.